**Where ncr-writeup gets each kind of information**

The ncr-writeup skill in Anthropic's Claude for Manufacturing plugin builds a nonconformance report (NCR) from several sources, and each one has a defined role.

| Information | Source |
|---|---|
| Work orders, lots, on-hand inventory | The `data-consolidate` consolidated dataset, a workbook whose `inventory` tab has one row per part per location |
| Shipments | The ERP system, Oracle NetSuite or Infor M3 |
| Drawings, specs, quality document library | Microsoft 365 |
| Inspection measurements | The quality system export, in CSV or XLSX |
| Vocabulary, sites, standards, template location | The `## Plant context` block |

**Export versus workbook.** An NCR quotes the condition as measured, which means the value the gage wrote and not the normalized one, so measurements come from the quality export. Identity still comes from the consolidated dataset: which work order, which lot, and where the parts are.

**Workbook versus ERP.** The workbook never carries shipments. The skill adds a caution about Infor M3, whose delivery lines carry no lot. They yield only candidate shipments by part and date, and each is unverified until confirmed.

**Controlled template versus house style.** The NCR goes on the plant's or the customer's controlled template and never uses the house style. The plant's template is captured during `onboarding`. Local wording carries through as well, so a plant that says "traveler" receives an NCR that says traveler.

**Connected versus unconnected.** No connector is required. The skill runs on pasted findings, inspection exports and uploaded drawings.